Sketching features for a novel-drafting app on iPad, a developer wonders how far the credential on each device will stretch. She needs it to generate scenes and to measure chapter length, and she is unsure whether it opens up anything else in her account.

Her app uses App Attest through Claude for Foundation Models, the Swift package in beta for the OS 27 betas. After a physical device proves the app is genuine, Anthropic issues it an access token with narrow reach. The token can do two things: send messages and count tokens. It is scoped to the workspace that the app integration, her app's registration in the Claude Console, belongs to. It expires after 1 hour. A long writing session needs no special handling from her, because the package requests a new token as the old one expires. Any other API operation falls outside what this token allows.